Twelve Data is a connector listed in the Claude marketplace that gives Claude access to global financial market data. Its listing describes a single, AI-powered interface that reaches real-time prices, 100+ technical indicators and fundamentals. The asset types named in the listing's summary are stocks, forex, crypto and ETFs (exchange-traded funds). The marketplace page carries an "Add to Claude" button for the connector.